**Stopping the checks versus removing the feature: two levels of "off"**

Risk detection in self-hosted Claude Managed Agents can be turned off at two levels, and the two use different tools.

| Level | Where | Action |
|---|---|---|
| Stop the checks | Console, **Risk detection** page | **More actions**, then **Turn off risk detection** |
| Turn off the feature on the server | Settings file | Set `serve: false` under `risk_detection` and apply the change |

The console action ends the checks. It does not turn off the feature on the server, which is a separate step in the settings file:

```yaml
risk_detection:
  serve: false
```

Order matters for the server-level step. Risk detection can pause agents, and once the feature is off on the server, the console has no way to resume them. Look for paused agents first and resume every one that you want running again.

Docker Compose deployments add one more place to look. If `.env` contains a `CMA_RISK_DETECTION__SERVE` line, that line takes precedence over the `serve` value in the settings file. Delete the line, then follow the Docker Compose restart step.

A full shutdown on Docker Compose therefore runs in this sequence:

1. Click **More actions**, then **Turn off risk detection**, to stop the checks.
2. Resume the paused agents that you still need before touching the server setting.
3. Set `serve: false` under `risk_detection` and apply the change.
4. Remove any `CMA_RISK_DETECTION__SERVE` line from `.env` and follow the restart step.